**Q: Building on Managed Agents here. Is a Claude refusal something I'd ever see, and what would it look like?**

Yes, you can see one. Managed Agents is one of several places on Claude Platform where a refusal, a request that the model declined, shows up. Refusals also appear in batches, threads and compaction.

Anthropic's refusal responses reference describes how a refusal shows in each of those four features. It also documents the fields a refusal carries and when it arrives. Read the Managed Agents part for your current project, and return for the other parts if you later add batches, threads or compaction, so that your detection code matches each feature you use.